**Two editing passes between drafting and testing a Skill**

The conciseness pass and the information architecture pass are applied to the first draft of an Agent Skill before it is tested. The draft comes from Claude A, the Claude instance helping to author it. The first pass removes explanations Claude does not need, such as what win rate means. The second organizes the content more effectively, for example by moving the table schema into a separate reference file because more tables might be added later.